# Code review: an activity log for a TypeScript Agent SDK app

The submitted loop logs compaction, tool summaries, hooks and background shell commands:

```typescript
for await (const m of query({ prompt })) {
  if (m.type !== "system") continue;
  if (m.subtype === "status") log("Compacting");
  if (m.subtype === "tool_use_summary") log(m.summary);
  if (m.subtype === "hook_started") log(m.stdout);
  if (m.subtype === "task_notification") log(m.usage.duration_ms);
}
```

**Status.** On `SDKStatusMessage`, `status` is either `"compacting"` or `null`, so the label must depend on the value. The message may also include `permissionMode`, a `compact_result` of `"success"` or `"failed"`, and a `compact_error` string.

**Tool summary.** `SDKToolUseSummaryMessage`, which summarizes tool usage in the conversation, isn't a `system` message. Its `type` is `"tool_use_summary"`, so the first `continue` discards it. It holds `summary` and the string array `preceding_tool_use_ids`.

**Hooks.** `SDKHookStartedMessage` fires as a hook begins and has `hook_id`, `hook_name` and `hook_event`, but no `stdout`. The `stdout`, `stderr` and `output` strings are on `SDKHookProgressMessage` (`hook_progress`), sent while the hook runs.

**Command duration.** For a shell command, use the `duration_ms` outside `usage` on `SDKTaskNotificationMessage`. It requires Agent SDK v0.3.334 or later and is missing when Claude Code couldn't time the command, as with one that failed to start.

Revised:

```typescript
for await (const m of query({ prompt })) {
  if (m.type === "tool_use_summary") log(m.summary, m.preceding_tool_use_ids);
  if (m.type !== "system") continue;
  if (m.subtype === "status") {
    if (m.status === "compacting") log("Compacting");
    if (m.compact_result === "failed") log(m.compact_error);
  }
  if (m.subtype === "hook_started") log(m.hook_name);
  if (m.subtype === "hook_progress") log(m.stdout, m.stderr);
  if (m.subtype === "task_notification") log(m.duration_ms ?? "not timed");
}
```